**Six passed checks for a Zoom Video SDK WinForms app**

A 30fps cap that keeps the UI from being overloaded is one of the practices approved in the Zoom plugin's Windows Video SDK production review. Five more sit beside it: try/catch around every operation, proper Base64 URL-safe handling in the JWT token decoder, bitmap disposal through `.Image?.Dispose()` ahead of each new assignment, form-closing cleanup in which `OnFormClosing` calls `LeaveSession` and `Cleanup`, and consistent thread marshaling with `InvokeRequired` and `BeginInvoke`. "UI Integration Guide for Zoom Video SDK Windows", in Anthropic's knowledge-work-plugins repository, attributes these passes to the sample named ZoomVideoSDK.WinForms.